**Keeping an organization's blocks in force on an SSH remote machine**

To keep an action blocked while people use Claude Desktop over SSH, an organization can't assume that the plugin containing the blocking hook arrives intact. The copy that Desktop puts on the remote machine may have no hooks, as happens when the user's computer or the remote machine is on Windows, and then the hook doesn't run in SSH sessions. The remedy belongs to the administrator: have them define the hook on the remote machine itself.